The `update` method on `client.organization.plugins.installation_settings` in the Python SDK writes one installation setting through the Claude Enterprise Plugins API. The target comes first as a positional argument, followed by `plugin_id` and `installation_preference` as keywords. It returns a `plugin_installation_setting` with `plugin_id`, `target`, `installation_preference`, `created_at` and `updated_at`; for a group, `target` is `{"type": "rbac_group", "rbac_group_id": ...}`. There is no `id`, because the pair `(plugin_id, target)` addresses a setting.

```python
import anthropic

client = anthropic.Anthropic()

setting = client.organization.plugins.installation_settings.update(
    "rbac_group_01F3xQqQzXyWvUtSrQpOnMlK",
    plugin_id="plugin_01Hq3vX8kZcN2mB7pR4tY9wL",
    installation_preference="available",
)
print(f"installation_preference: {setting.installation_preference}")
```